The Customer.io connector lets Claude build and edit three kinds of messaging in a Customer.io workspace: automations (also called campaigns), broadcasts, and newsletters. It also lets Claude create segments from audience definitions written in plain English. For individual customers, Claude can use the connector to inspect profiles and their attributes and to update them.